A bike-sharing operator suspended its fleet-rebalancing agent and now wonders whether the route files start with a fresh retention window. The deployment is self-hosted Claude Managed Agents on Kubernetes, where `dispatcher.retentionDays` counts days for a session's `/workspace` volume.

The answer depends on one condition. Those days restart from zero only if the dispatcher recorded the agent's pause. When no record exists, idle time can keep running straight through the pause, and an overdue session can lose `/workspace` soon after the unpause. The dispatcher checks every 5 minutes and records a pause only while the setting is above `0`.

An operator who is unsure can reset the idle time directly: as an administrator, wait for `paused`, and send each idle or `paused` session an update session request with no changes just before unpausing. On an older release, also check whether this setting can delete files during a pause.